# Design note: a history view for spend limit increase requests

An internal dashboard stores the objects returned by the Claude Admin API's Approve Spend Limit Increase Request endpoint, which approves a member's pending request for a higher per-user spend limit. This note records how three parts of that object are displayed.

**How it was resolved.** The view branches on `resolution.type`. A request approved through the API call shows `{"type": "decision"}`. That value does not prove the API was used, because it also covers deny calls, an admin's action in claude.ai and actions by Anthropic. The label is therefore "Decision". The value `auto_approval` is reserved for approvals made automatically under the organization's auto-approval setting, and `resolution` is `null` while a request is pending.

**Who was involved.** One component renders users for both `actor` (the submitter) and `resolved_by` (the approver or denier). A user object looks like this:

```json
{
  "deleted": true,
  "email_address": "email_address",
  "name": "name",
  "type": "user_actor",
  "user_id": "user_01WxYzAbCdEfGhJkMnPqRsTu"
}
```

Rows are keyed on `user_id`, since `name` and `email_address` are null when the account is unavailable or deleted. `deleted` is true only for deleted accounts. The component checks `type` first, because `resolved_by` can be a scoped Admin API key or `null`.

**Whether the limit is temporary.** When `spend_limit.auto_raise` is not `null`, the row gets a badge. Such a raise comes from an automatic approval and exists only on a Claude Enterprise member's per-user limit. The object holds `expires_at`, `spend_limit_increase_request_id` and `reverts_to`, which can take the form `{"type": "amount", "amount": "50000"}`. The badge says "reverts after" the expiry, as Anthropic reverts the limit some time after `expires_at`.